Midway through a conversation, a team deploys a revised definition for a search tool and keeps the tool's name. The agent runs on Sonnet 5.5+, where the Claude API's preserved thinking checks that the tool set still matches what earlier reasoning saw. An edit like this cannot naturally be expressed as an addition, and a connector that re-lists its tools is in the same position. The rename-and-withdraw form is possible, though it is seldom worthwhile. The append-only route, on platforms that offer it, is a beta: `inline-tools-2026-09-15`.